**Decision guide: using cim-builder and making its judgment calls**

**Does the request fit the skill?** It fits when the job is organizing company data for a sale process, preparing sell-side materials or drafting a Confidential Information Memorandum (CIM). The cim-builder skill, found in the Investment Banking plugin of Anthropic's anthropics/financial-services GitHub repository, structures and drafts CIMs for sell-side M&A. It aims for an investor-ready, professional document whose formatting and narrative flow are consistent.

**How does it start?** The skill triggers on "offering memorandum", "info memo", "draft CIM", "sell-side materials", "confidential information memorandum" or simply "CIM". The plugin also provides the command `/cim [company]`.

**If the draft is very short or very long:** aim for 40-60 pages in total. The skill's reasoning is that buyers need enough detail to inform first-round bids and won't read a document that is too long.

**If several selling points compete for space:** the investment highlights should address growth potential, margin profile and defensibility, which the skill names as the three things every buyer cares about.

**If the business has a material issue:** do not hide it. The skill treats the CIM as a sales document that leads with strengths, and it warns that buyers will find material issues in diligence.

**If the financials are normalized or adjusted pro forma:** label the adjustments clearly and explain them.

**If the story and the price diverge:** revisit the narrative. A CIM sets expectations on valuation, so the skill says to make sure that its narrative supports the asking price.